**Our backend won't be done for a while, but the frontend team wants to start now. Can the Postman plugin for Claude help with that?**

It can, through `api-mocking`. That component of the Postman plugin is meant for cases where something needs an API that isn't built yet or can't be reached yet, and a frontend is one of the listed examples, along with a client or a demo. It also fits the provider's side of the same situation, when you want other teams to build against your API before it ships. You can also simply ask the agent to mock an API, which is another case `api-mocking` is intended for.